**Why an Airwallex reminder comes from the owner's mailbox**

A reminder about an overdue invoice is meant to be the business owner's own message, written in the owner's voice and sent from the owner's mailbox. That rules out one option Airwallex makes available: passing a `shopper_email` to `create_payment_link`, which would have Airwallex email the link itself. Claude is instructed to leave that option unused here by invoice-chase, a skill in Anthropic's small-business plugin.